**Q: Python SDK, Claude Managed Agents. What's the right way to loop over a session's threads when some belong to advisors, and can I skip the ones I don't care about?**

List them with the beta `threads.list` call and branch on the agent's type for the label:

```python
for thread in client.beta.sessions.threads.list(session.id):
    agent = thread.agent
    label = agent.type if agent.type == "advisor" else agent.name
    print(f"[{label}] {thread.status}")
```

Advisor threads print under `agent.type`, and all others print under `agent.name`. The full list also contains the primary thread, which is the session-level one.

By default you get threads of every status. To narrow the result, add `statuses[]` to the request, once for each status you want. For running and idle threads, the query string is `?statuses[]=running&statuses[]=idle`.